**Q: I've always typed a chart's numbers into the prompt so Claude wouldn't misread them. That's still the safer approach, isn't it?**

With Claude Opus 5.5, Anthropic recommends attaching the chart and skipping the retyping. Share the chart, screenshot, or diagram itself with the model. Anthropic's November 12, 2026 article on Opus 5.5 for knowledge work says that workarounds built for earlier models, such as transcribing a chart's values, may no longer be needed. The same article calls Opus 5.5 Anthropic's best Opus model for vision and reports that, even at its lowest effort setting, it read values off dense charts more accurately than Opus 5 did at its highest.